**One classifier, two names**

Jonas built a custom classifier for his company's review rules and has been pasting it into each repository that needs it. With a Claude Approvals organization policy, the shared `.claude/approvals.yml` in the config repository `claude-config`, one copy is enough.

He saves the classifier in `claude-config`, in the folder `.claude/classifiers/<name>/`, and merges it there first. How he refers to it depends on which file he is editing. The organization policy, which sits in the same repository, can reference it as `repo/<name>`. A policy file in any other repository references it as `org/<name>`.

Two cautions apply. An organization rule that uses a custom classifier can be billed for runs in every repository that it matches, even in observe mode. Before deleting a shared classifier, Jonas has to remove references to it, or Approvals refuses those policy files.